The response to a prompt cache pre-warm, a Claude API request sent with `max_tokens: 0`, comes back immediately and has three recognizable parts. `content` is the empty array `[]`, `stop_reason` is `"max_tokens"`, and `usage` is populated. Billing covers zero output tokens. The call is still not free: the tokens written to the cache appear as `cache_creation_input_tokens` and carry the normal cache-write charge.